**Q: Where exactly does a "think first" instruction belong for Claude Sonnet 5.5: the user message, the top of the system prompt, somewhere else?**

Put it at the end of the system prompt, worded like this:

```text
Think the problem through before you answer.
```

Pair it with adaptive thinking. In that mode, the line makes Claude Sonnet 5.5 think before answering more often, which helps on JSON tasks that need several steps of working out.

Check your thinking setting before adding it. `thinking: {"type": "between_tools"}` runs the model without up-front thinking. In a request that has no tools, Claude Sonnet 5.5 doesn't think before it answers under that setting, and the line has no effect at all.